**We're a small shop thinking about subscriptions through Mollie, and I'd love to have Claude help set things up. What tools does Mollie's plugin give it for customers and subscriptions?**

Mollie's plugin in the Claude marketplace is built on the Mollie MCP server, and its tool list covers three related areas here. CreateCustomer is the customer tool. Mandates have two tools, CreateMandate and GetMandate. Subscriptions also have two, CreateSubscription to start one and CancelSubscription to end one. The listing names subscriptions, along with payments and account data, as one of the things the server lets AI agents handle through the Mollie API.